**Troubleshooting: a file changed in a `read_only` memory store**

*Applies to:* self-hosted sandboxes for Claude Managed Agents (beta, header `managed-agents-2026-04-01`).

**Symptom.** A session attached a memory store with `read_only` access, yet a file under `/mnt/memory/` now has different content, and later tool calls keep reading the altered text.

**Background.** Anthropic hosts memory stores along with their version history. What sits under `/mnt/memory/` is a working copy, which your worker (the process that serves sessions in your sandbox) maintains while it serves the session and deletes when it finishes.

**Cause.** `read_only` protects the store from upload. It does not make the local files immutable. Three protections are in place:

- The worker's `write` and `edit` tools refuse to write under the store's directory.
- Nothing from that directory is uploaded by the worker.
- The memory store endpoints reject writes to the store made with the session's `secret`, its per-session credential.

Look for the change in a path that these protections do not cover. A command run through the `bash` tool can alter the local copy. Custom tools and MCP servers served from the sandbox can do the same, since they run with the worker's permissions.

**What happens next.** The worker will not restore the file on its own, so tool calls see the changed content for as long as it serves the session. The exception is a new version of that file appearing in the store during that time. In that case, the next sync overwrites the local file with the new version.

**Fix.** Disable the `bash` tool for the agent, and give it no custom tools or MCP servers that write to the sandbox's filesystem.